**Q: I assumed the BigCartel Sales & CRO Skills - Automations.app plugin only looks at product pages. Is that all it covers?**

No, product pages are one area among several. The plugin's listing in the Claude marketplace says it helps improve product pages, mobile navigation, shipping clarity, checkout, limited drops, discounts, launch pages and opt-in signup flows for a Big Cartel shop. It also has a measurement side: the listing says it measures orders and profit with what it calls "small-shop-friendly scorecards." A seller planning a limited drop or a discount is therefore within the plugin's stated scope, as is one who wants to track orders and profit.